**I'm just starting with Claude Managed Agents and my worker runs on my own server. I figured each session's history vanishes once the task is finished. Right?**

No, the history stays. A session in Claude Managed Agents (beta) is a stateful resource, and its transcript persists until you delete it. That holds for a session whose tools ran in a self-hosted sandbox just as it does for any other Managed Agents session. Finishing the task isn't what removes the transcript; your deletion is.

Your server handles tool execution: the worker runs each tool call locally and posts the result back to Anthropic's side, where Claude runs.

These sessions are also not eligible for zero data retention (ZDR). The only exception is self-hosted Managed Agents under Legacy ZDR.